**Multi Round-Trip Requests (MRTR)**

Multi Round-Trip Requests (MRTR) is a Model Context Protocol (MCP) pattern that specification revision 2026-07-28 introduced under SEP-2322. It replaced server-initiated requests such as `roots/list`, `sampling/createMessage` and `elicitation/create`. A server that needs more information returns an `InputRequiredResult`, which is marked with this field:

```json
"resultType": "input_required"
```

The result's `inputRequests` field carries the requests for the additional information. The client then retries the original request and provides that information in `inputResponses`.